Dana, a technical writer, asked Claude Code an aside about a flag's name, pressed Enter too soon, and watched the answer vanish. Her first thought is to type the whole question again.

She doesn't need to. Side questions asked with `/btw` appear in a dismissible terminal overlay, and running the command with no question brings that overlay back:

```
/btw
```

It reopens on her most recent exchange, so the answer she dismissed is there to read. Above the current answer, the overlay shows her five newest earlier side questions as a dimmed list. If she has asked more than that, it also shows a count of the older ones. Because `/btw` questions don't add to the conversation history, reopening the overlay is the way to return to them.